**`subject_prefix` and `audience` together**

`subject_prefix` and `audience` are two exact pins for the `match` block of an Anthropic federation rule, the resource that decides which Okta tokens can be exchanged for Claude API access:

```json
"match": {
  "subject_prefix": "0oa1b2c3d4e5f6g7h8i9",
  "audience": "https://api.anthropic.com"
}
```

Give `subject_prefix` the service app's full Client ID and no trailing `*`. Give `audience` the value configured on the Okta authorization server, so that Anthropic rejects tokens issued for a different audience.